Making a design move, checking engine method signatures, applying a brand kit, generating a new design, consulting canvas formats and looking up documentation are six separate jobs. The skills that handle them are, in that order, animate, api, brand, create, formats and guide. They appear alongside the Codesign component among the included items on the Claude marketplace listing for the CoDesign plugin.